PDF support handles document input on Claude Platform, and Citations concerns the answers. With PDF support, you send PDFs to Claude and it reads the text, pictures, charts and tables in them. With Citations, Claude's answers about your documents cite the exact passages that support each claim.